**Porting memo: our Claude contract assistant on Amazon Bedrock (`bedrock-runtime`)**

To the platform team: the assistant currently calls the Claude API with automatic prompt caching, meaning that each request body carries a single top-level `cache_control` field and the system places the cache breakpoint on the last cacheable block. That field has to be removed from the `bedrock-runtime` build.

**The constraint.** Amazon Bedrock (`bedrock-runtime`) is the only platform without automatic caching. It answers a top-level `cache_control` field with a 400 error. Every other platform accepts the field, so our Claude API build stays as it is.

**What is not the cause.** Choosing another model does not help. Prompt caching is supported on all active Claude models in both forms, automatic and explicit, and this restriction belongs to the platform.

**The replacement.** We switch to explicit cache breakpoints, which put `cache_control` directly on individual content blocks. A marked text block looks like this:

```json
{
  "type": "text",
  "text": "You review supplier contracts and flag unusual clauses.",
  "cache_control": { "type": "ephemeral" }
}
```

**What we gain.** Explicit breakpoints give more control than the automatic method. They suit prompts whose sections change at different frequencies, and ours is such a prompt: the review instructions change a few times a year, the contract changes with each session, and the questions change on every turn. We can mark the end of the instructions and the end of the contract separately and so decide exactly what gets cached.

**What we take on.** Nothing moves the breakpoint forward for us on `bedrock-runtime`. If we want the growing conversation cached there, our code has to place the marker on the newest block itself.